`web_fetch_result` is the type of the `content` object inside a successful `web_fetch_tool_result` block from the Claude API's web fetch tool. It records the `url`, the `retrieved_at` timestamp and a nested `content` of type `document`. For a text page, that document has a `title`, a `citations` setting and a `text` source with `media_type` `text/plain`, whose `data` is the page's text.

```json
{
  "type": "web_fetch_result",
  "url": "https://example.com/article",
  "content": {
    "type": "document",
    "source": {
      "type": "text",
      "media_type": "text/plain",
      "data": "Full text content of the article..."
    },
    "title": "Article Title",
    "citations": { "enabled": true }
  },
  "retrieved_at": "2025-08-25T10:30:00Z"
}
```